A literature-review agent replaces its early messages with a summary once the conversation gets long, using code the developer wrote herself. After each summary, Claude works as if its token allowance had been refilled.

The allowance is a task budget, the Claude API beta feature that gives Claude a token countdown for an agentic loop (header `task-budgets-2026-03-13`, supported models including `claude-opus-5-6`). When client code compacts or rewrites the history between requests, the server has no memory of what was spent beforehand.

The optional `remaining` field of `task_budget`, inside `output_config`, solves this. It carries the budget remainder over from a prior request and defaults to `total` when omitted. She tracks the tokens spent in the messages she removed, subtracts that amount from `total`, and passes the result as `remaining` on the next request. The countdown then continues where it left off.